A bike-share operator runs maintenance-planning agents on Google Kubernetes Engine (GKE). Reading the cluster's upgrade schedule, its developer wonders whether a newer GKE version could disturb the isolated pods where those agents run shell and file tools.

It can. Self-hosted Claude Managed Agents on GKE relies on the Agent Sandbox add-on for its sandbox pods, and GKE's automatic upgrades replace that add-on's `v1alpha1` API with `v1beta1`. The sandboxes have to move to the new API as well.

Two checks decide whether the operator is affected. The first reads the stored versions of the cluster's Agent Sandbox custom resource definitions (CRDs). The second reads the API version that each install of the sandbox Helm chart uses. If either one shows `v1alpha1`, a migration is required, even when the other check is clean. The path to follow then depends on the cluster's GKE version.